Every Monday, a gym chain's agent gathers attendance figures from each club and writes a summary. The club lookups are slow, and the owner's developer wants the agent to draft finished sections while the rest load. She would rather not rebuild the weekly job.

The job is a scheduled deployment on Claude Managed Agents, and async tools let an agent keep working while tool calls run. Scheduled deployments accept the `async_tools` field on both create and update, so she can update the existing deployment with `{"type": "enabled"}`. Each run's session copies the value, which means that the change applies from the next run.

A model support check, the same one used at session creation, runs when she turns the setting on. It runs again if she changes the agent while the setting is on. Any client that answers the calls must also suit async tools.